Suppose a Claude workspace moved off its bucket long ago, all the contents have outlived the retention period, and a cloud administrator wants to revoke Anthropic's permissions. One question comes first: could the bucket's storage destination be deleted? If so, delete it. If not, leave Anthropic's access in place until you have spoken with your Anthropic account team. This is the procedure for unused customer-owned buckets in Enterprise Frontier Safeguards (EFS), which is in beta.